**Worktree cleanup in Claude Code**

A worktree, the independent file tree that a Claude Code session gets when started with a command like `claude --worktree feature-auth`, is removed automatically when the session exits, provided the worktree is clean. There is one exception to the silent removal: if you named the session, Claude asks you first.